A QA analyst has written a list of test requests to check that an agent's network rules stay within the agreed limit. She suspects the list misses cases, since it contains only the requests she imagined.

The `openshell-policy` quickstart in anthropics/claude-quickstarts does not rely on such a list. For Claude Managed Agents in NVIDIA OpenShell sandboxes, it compares a policy with the ceiling, the signed file giving the most network access a kind of agent may hold. The quickstart's `agentpolicy` tool runs the proofs, and the decision is made by OpenShell's own prover, `openshell-prover`. That prover is a solver that reasons over both policies. According to the README, this means the proof covers every request the policy could allow, and not only the ones a test thought of.